Early hires at a growing startup used to be pushed into firefighting roles by operational load. More and more of that load can be handed to AI, which leaves the team's attention for the judgment calls that turn into the company's moat. Getting ready for launch changes too, becoming a continuous workstream instead of a scramble before release. This is Anthropic's account, set out in "The Founder's Playbook: Building an AI-Native Startup."